**Can we drop our bucket but keep Enterprise Frontier Safeguards?**

*Running the bucket is more work than we expected. Is it optional once EFS is enabled?*

It isn't optional. Enterprise Frontier Safeguards (EFS), in beta, requires customer-owned storage, so a workspace that stops using it leaves EFS. The storage location is central to the feature: EFS is Zero Data Retention because Sealed Safety Data (encrypted prompts, responses and model reasoning) is written to storage that you own. A workspace on Anthropic-managed storage isn't on EFS, since Anthropic stores encrypted copies of its prompts and responses. If you prefer Anthropic-managed storage, Enterprise Data Controls is the arrangement that keeps a workspace there, and on Claude Platform it still lets you use a customer-managed key and turn off Anthropic Human Review.